**Q: I attached a memory store to a Bedrock session without specifying access. It's read-only by default, right? And why does the response show two IDs?**

The default is the opposite. In a Claude Managed Agents session on Amazon Bedrock (beta), a returned `memory_store` resource has an `access` mode of `read_write` or `read_only`, and it is `read_write` if the request didn't set it. If you want `read_only`, set it at creation, since session resources cannot be changed afterward.

The two IDs identify different things. `id` starts with `sesrsc_` and identifies the session resource, meaning this attachment. `memory_store_id` (`memstore_...`) identifies the attached memory store. The resource also returns `instructions`, which is per-attachment guidance on how the agent should use the store and is null if unset.